`ecommerce-insights` and `ecommerce-manage` are two cross-platform skills in Windsor.ai for E-commerce, a Claude marketplace plugin. The first reports, ranks, compares and trends e-commerce performance across Shopify, Amazon Seller Central, WooCommerce, BigCommerce, Klaviyo and Google Merchant Center. The second makes confirmed changes on Shopify, Amazon Seller Central, WooCommerce, Klaviyo and Google Merchant Center, such as updating Shopify products and inventory and fulfilling orders.